A developer of a note-taking app with Claude-generated summaries wants help with a bug and plans to paste verbose logs into a GitHub issue. The logs come from the Anthropic TypeScript SDK with `logLevel: "debug"`, the level that records HTTP requests and responses, including headers and most bodies. The question is what those lines reveal.

The SDK redacts some authentication-related headers in its logs, such as `authorization` and `x-api-key`. The values of those two headers are therefore hidden.

Bodies are a different matter. Sensitive data in request and response bodies might still be visible in the log. In this app, the request body carries the note sent to Claude and the response body carries the summary, so both could show up. Before pasting, the developer should read through the logged bodies and remove anything unsuitable for the issue, or reproduce the bug with a sample note.